**Did you zip the skill's contents instead of its folder?**

A custom Claude skill is uploaded as a ZIP with the skill directory at the top level, but the files inside the directory can get compressed in place of the directory. The symptom is a `SKILL.md` entry that lacks the `my-skill/` prefix, where `my-skill` is the skill's folder name. The remedy is to go to the parent folder, the one containing the skill directory, and create the ZIP again. To see whether your archive has this problem, list its layout:

```bash
unzip -l my-skill.zip
```